**Before I promise persistent memory for our self-hosted Managed Agents rollout, what prerequisites could rule it out?**

Check the worker and the platform. On a `self_hosted` environment in Claude Managed Agents, memory stores (public beta; text documents that persist across sessions) depend on the SDK worker `EnvironmentWorker`, available in Python, TypeScript and Go. It downloads each attached store to `/mnt/memory/<store-name>/` and syncs it with the store on an interval. The `ant` CLI worker does not mount stores, so a deployment built on it has to move to `EnvironmentWorker` to use them.

As for the platform, memory stores are not available on self-hosted environments on Claude Platform on AWS or on Claude Models on Google Cloud (Anthropic managed).